**The standing on-call policy in oncall-kit's webshop example**

Anthropic's GitHub repository anthropics/oncall-kit includes a worked setup run in `examples/run1-webshop`, and one of its artifacts is `ONCALL.md`. The file is fictional. It describes a made-up web shop's checkout and payments on-call in the channel `#checkout-oncall`, so its thresholds, team names and dates are illustrations rather than recommendations. The run deliberately avoids CI as its subject, to show that the kit discovers a team's own failure classes instead of assuming those of CI.

`ONCALL.md` is the standing policy. In the example it was filled in at the Interview gate, the setup phase in which paging thresholds were set and routing conflicts settled, on 2026-06-02. Later changes arrived by pull request, including the weather opt-in on 2026-07-06. Its sections cover scope, incident records, incident lifecycle, paging policy, severity norms, deploy windows, the routing tree, alert-rule proposals, a read-only guarantee, status on demand and the weather report, and handoff and sitreps.

Two boundaries frame the rest of the policy. First, the kit plugs into the company's existing incident process, which keeps incident severity levels, incident command and stakeholder communications. Under the policy, Claude never runs an incident and never addresses stakeholders outside the on-call channel.

Second, the agent "never changes the state of any monitored system," and humans carry out all mitigation. The policy limits its outputs to channel messages, entries in `lessons.md`, `paging-log.md` and `eval/shadow-log.md`, updates to the opted-in "Checkout weather" canvas, proposed diffs as PRs, and pages. Proposed alert rules follow the same line: they come as paste-ready Grafana alert-rule YAML, and the default install mode, "human installs," keeps the kit fully read-only.